**Can someone show a Python example that prints Claude's progress notes between tool calls?**

This Messages API request enables the beta display setting for progress updates on `claude-opus-5-5`:

```python
import anthropic

client = anthropic.Anthropic()

response = client.beta.messages.create(
    model="claude-opus-5-5",
    max_tokens=16000,
    thinking={"type": "adaptive", "display": "updates"},
    betas=["thinking-display-updates-2026-08-18"],
    system="Before each tool call, say what you found and what comes next.",
    tools=[
        {
            "name": "read_file",
            "description": "Read a file in the repository.",
            "input_schema": {
                "type": "object",
                "properties": {"path": {"type": "string"}},
                "required": ["path"],
            },
        }
    ],
    messages=[
        {"role": "user", "content": "Logins fail after an hour. Find out why."}
    ],
)

for block in response.content:
    match block.type:
        case "thinking" if block.thinking:
            print(f"Update: {block.thinking}")
        case "tool_use":
            print(f"Tool call: {block.name}")
        case "text":
            print(block.text)
```

The loop prints `block.thinking` only when a thinking block has text, which skips the empty reasoning blocks. It prints `block.name` for tool calls and `block.text` for ordinary text.